# Strings and Block Lists: One Pattern Behind Claude Vision and Caching

Several parts of a Claude API request can be written either as a plain string or as a list of content blocks. A content block is a small object with a `type` key and the fields belonging to that type. In the Python SDK, the list form becomes useful whenever a piece of the request has to carry more than words.

The `system` parameter of `client.messages.create` takes both shapes. A string suffices for automatic prompt caching, the recommended approach, where `cache_control={"type": "ephemeral"}` is a top-level argument of the call. Manual caching places the same value, `{"type": "ephemeral"}`, as a key inside one block, and a string offers no place for that key, so the system prompt is written as a list:

```python
# string form, paired with top-level cache_control
system = "You are an expert on this large document..."

# list form, with the marker on the block itself
system = [{
    "type": "text",
    "text": "You are an expert on this large document...",
    "cache_control": {"type": "ephemeral"},
}]
```

A user message follows the same logic. Its `content` is a string for text alone, and it turns into a list when a picture travels with the question. The list mixes an image block with a text block and goes through the ordinary `client.messages.create` method:

```python
content = [
    {"type": "image", "source": {"type": "url", "url": "https://example.com/image.png"}},
    {"type": "text", "text": "Describe this image"},
]
```

The nested `source` object says where the picture comes from. A URL source, as above, has two fields: `type` set to `"url"`, and `url`. A base64 source has three: `type` set to `"base64"`, a `media_type` such as `"image/png"`, and `data`, which holds the encoded image.